**Q: Did I get this right, that Claude landed on a known prompt-optimization method at League without anyone suggesting it?**

Yes, that is League CEO Dan Galperin's account. League was working out how to build a system that reads its AI agents' performance scores and rewrites their prompts automatically, and it started with an exploratory session with Fable running parallel agents. In that early exploration, Galperin said, Claude arrived at an approach matching GEPA, a published prompt-evolution technique that nobody had pointed it to. Claude then ran the check that confirmed the two were the same. Galperin reported this in Anthropic's customer Q&A with League, a North American company that builds software for health plans and providers.